A developer at a hotel booking platform captures an agent's token request, goes for coffee, and replays it against a local server. The time check rejects it, and the developer suspects a bug.

The rejection is correct. A workload authorization grant from Claude Managed Agents (beta, available by request) is a JWT that identifies an agent and its organization, and it expires at most 45 seconds after it's issued. Anthropic sets four related claims: `iat` is the issue time, `nbf` the not-before time, `exp` the expiry time, and `jti` a unique ID.

```json
{
  "iat": 1796745600,
  "nbf": 1796745585,
  "exp": 1796745645,
  "jti": "K7QZ3M2XVBN4WJ5RT6YHCD2PLE"
}
```

In this excerpt `exp` is 45 seconds after `iat`. The server accepts a grant only when the current time is between `nbf` and `exp` and it hasn't already accepted that `jti`.